A technical writer keeps getting outdated answers because Claude Code reads an old documentation site. He has blocked it with one rule per subdomain and one per port, and the list grows whenever he discovers another address.

Two patterns for `WebFetch(domain:…)` rules shorten that list. Claude Code 2.1.359, released January 5, 2027, changed how such rules are read in `permissions.deny` and `permissions.ask`. A leading dot, as in `.example.com`, came to mean the site and its subdomains. A trailing `:*`, as in `example.com:*`, came to mean every port.

```
WebFetch(domain:.example.com)
WebFetch(domain:example.com:*)
```

He puts these rules in `permissions.deny` to block the fetches, or in `permissions.ask` if he wants to be asked first. The change named those two lists, so they are where he can rely on this reading of the patterns.